**Does Anything's agent only look at the source code of a user's app?**

It sees more than that. Anything designed its architecture so the agent has full visibility into the user's stack, which includes runtime behavior as well as the codebase. According to Anthropic's case study, that design puts three demands on the underlying model: strong tool calling, reliable reasoning across many steps and consistent coding quality. For this reason Anything's model evaluation went beyond raw generation quality, and the company chose Claude to run the agent, which it built with the Claude Agent SDK.